The founder of a car-wash chain's loyalty app assumed that anything with an `anthropic.com` domain would keep its encryption current by itself. His membership MCP server sits on a VM and answers Claude through containers installed with programmatic access.

That assumption is wrong for MCP tunnels on Claude Platform, a research preview feature. In a Docker Compose deployment, the operator is responsible for the server certificate: monitoring when it expires and renewing it before that date arrives.

Programmatic access means the deployment includes the setup component, defined as the `setup` service, and that component handles renewal when asked. He changes into the `mcp-tunnel/` deployment directory and runs:

```bash
docker compose run --rm setup renew-cert --output=dir:/data
```

The tunnel's proxy then picks up the new certificate automatically, with no restart.